A content strategist has two complaints about drafts that cross her desk: they take hours to rewrite, and her team keeps returning to the same ideas. She wants to know whether AI drafts would add to the first problem or help with the second. Anthropic's case study on Copy.ai, a go-to-market AI platform that was using the Claude 3 models Opus, Sonnet and Haiku, made claims on both. It stated that Claude produced high-quality, creative content that minimized the need for extensive editing and revisions. It also said Claude models were adept at maintaining brand consistency and at uncovering creative angles that humans may overlook, which can completely change how a marketing team approaches its content strategy. The claim is that heavy editing was minimized, not removed.